For each day in a date range, a Claude Enterprise organization can get seat and invite counts, overall daily, weekly and monthly active users, adoption rates, and usage by product. Cowork counts are always included, while those for Chat and Cowork unified, chat, Claude Code, Claude Design, Claude Tag, Claude in Office and Claude Science may be missing. Each day's object is bounded by `starting_at` and `ending_at` and sits in a `data` array beside a `next_page` field. This is the 200 JSON response of the Claude API's Get Activity Summaries endpoint, `GET /v1/organizations/analytics/summaries`, called with a `read:analytics` key.